`state` is the read-only attribute of the `anthropic_telemetry_destination` data source, in Anthropic's Terraform provider, that tells whether an OpenTelemetry destination receives deliveries. Its nested attributes are `enabled` and `disabled`. Terraform does not change `state`. If the API has disabled a destination, enabling it again is done through the Console or the API.